# Decision guide: which scope suffix does a Zoom Workspaces call list?

Zoom granular OAuth scopes come plain or with an `:admin` or `:master` suffix. These questions sort Workspaces endpoints by the forms given in the granular-scopes reference of the Zoom plugin's OAuth skill, in Anthropic's knowledge-work-plugins repository.

**Are you only listing or viewing workspaces?** A plain scope is available. List workspaces, Get a workspace, and List workspace additional information with time range all take `workspace:read:list_workspaces`, or `workspace:read:list_workspaces:admin`.

**Will you create, change or remove a workspace?** Only admin scopes are listed: `workspace:write:workspace:admin` to create, `workspace:update:workspace:admin` to update and `workspace:delete:workspace:admin` to delete.

**Does the call touch workspace assets?** Even reading is admin-only. Getting one asset or all of them takes `workspace:read:asset:admin`. Creating, editing and deleting take `workspace:write:asset:admin`, `workspace:update:asset:admin` and `workspace:delete:asset:admin`.

**Is it a calendar free/busy event?** Get Workspace Calendar Free/Busy Event takes `workspace:read:workspace:admin`. Set Workspace Calendar Free/Busy Event takes `workspace:write:workspace:admin`, the scope also listed for creating a workspace.

**Do you need workspaces released by timeout?** Request `zoom_rooms:read:list_release_infos:admin`. List released workspaces by timeout uses this Zoom Rooms scope instead of one starting with `workspace:`.

**Are you looking for a `:master` scope?** Two Workspaces endpoints list one. Update workspace settings accepts `workspace:update:setting:admin` or `workspace:update:setting:master`, and List workspace reservation questionnaires accepts `workspace:read:reservation:admin` or `workspace:read:reservation:master`. No other endpoint in the Workspaces group has a `:master` entry.